**Anthropic Python SDK v1.0: minimum Python version and removals**

Anthropic Python SDK v1.0, released August 20, 2026, requires Python 3.10 or later. It also removes surface that had long been deprecated. The removals include the legacy Text Completions API, the `temperature`, `top_p`, and `top_k` parameters on Messages methods, and the client-side `compaction_control` option of the tool runner. The v1 migration guide in the `anthropic-sdk-python` repository lists every change with before-and-after snippets.